Ines, an engineering manager, tried to judge how much work Claude Code does at different settings by comparing a bug fix from one day with a refactor from another. The tasks were too different to tell her anything.

To compare effort levels (how hard the model works on a request), Claude Code should get one identical prompt in every run. The suggested task is deliberately boring, which leaves the levels room to differ. She pastes this into fresh sessions at low, default and max effort:

```text
Write a script that converts a CSV file to JSON. Save it as csv_to_json.py in this folder. Test it on this CSV, saved as sample.csv:
name,team,start_date
Priya,Payments,2024-03-18
Marcus,Platform,2023-11-02
Lena,Support,2025-01-27
```

Every run is asked for `csv_to_json.py`, tested against `sample.csv` with its three columns: name, team and start_date. Each session uses its own empty folder.